**If my name got swept up from some public website into Anthropic's training data, is it now tied to me in their records?**

According to Anthropic, it isn't. Personal data that Anthropic collects incidentally in its training data, such as a name, contact information, or work or biographical details, is not linked to a specific individual. One consequence matters if you later make a privacy rights request: there are limitations on Anthropic's ability to identify which training data relates to you. You can still contact Anthropic if you are concerned about your personal data appearing in a Claude response. This comes from Anthropic's privacy guidance for consumer products such as Claude Free, Pro and Max.